# Listing local sessions in the Claude Compliance API

The Claude Compliance API offers "List local sessions" at `GET /v1/compliance/apps/sessions/local`. One call covers the local sessions of every organization that the API key may read. A request must send the `anthropic-version` header, while the `x-api-key` header is optional. This request authenticates with a bearer token:

```bash
curl https://api.anthropic.com/v1/compliance/apps/sessions/local \
    -H 'anthropic-version: 2026-10-21' \
    -H "Authorization: Bearer $ANTHROPIC_COMPLIANCE_API_KEY"
```

The response has two top-level fields: `data`, an array holding one page of sessions, and `next_page`, a cursor for the page after it.

## What identifies a session

Every element of `data` has `type` set to `"compliance_local_session"`. Its `id` begins with `clls_` and is unique within the parent organization. The format of the `id` may change without notice, so a client should handle it as an opaque string. Two further fields place the session: `organization_uuid` is the UUID of the child organization that the session belongs to, and `workspace_id` is a tagged ID beginning with `wrkspc_`, or null when the session is not attributed to a workspace.

## Order and page size

Sessions arrive newest first, sorted by `created_at` descending, where `created_at` is the time of the session's first retained inference call. When two sessions share a `created_at`, a fixed server-side order breaks the tie. The `updated_at` field, the time of the last retained call, plays no part in the sort, so recent activity does not move an older session up the list.

The `limit` query parameter caps the number of results. It accepts values from 1 to 500, and a request that omits it gets up to 100.